Switching off extra usage for an Anthropic organization does not erase its `organization` spend limit: the `amount` is retained and takes effect again when extra usage is turned back on. While extra usage is off, the Anthropic Terraform provider reports `false` in a read-only Boolean that stays `true` for every other kind of limit. That Boolean is `is_enabled` on the `anthropic_beta_spend_limit` resource.